**Q: What happens if someone breaks one of the OFL 1.1 conditions?**

The license ends. The termination clause of the SIL Open Font License (OFL) 1.1, as it appears in THIRD_PARTY_NOTICES.md of Anthropic's anthropics/skills repository, reads: "This license becomes null and void if any of the above conditions are not met." The word "any" means that failing a single one of the five conditions is enough. Selling the font by itself would trigger the clause, for example. So would bundling it with software while omitting the copyright notice and license, or distributing the font under a different license.